**Replacing a token you supply with one your server obtains**

Supplying a token yourself is not the only way for self-hosted agents to reach an MCP server guarded by an authorization server. A beta added on December 9, 2026 to self-hosted Claude Managed Agents lets the server obtain OAuth access tokens, one for every agent. It belongs to agent identity and is known as workload authorization grants.